**Attaching Python tool functions to an existing Managed Agents session**

Given a Claude Managed Agents session and an async function that implements one of its agent's custom tools, connecting them takes an `AsyncAnthropic` client, one call to create a runner and one to run it. The creating call receives `session.id`, `tools=[run_tests]` and `max_idle=None`.

```python
async def main() -> None:
    client = AsyncAnthropic()
    runner = client.beta.sessions.events.tool_runner(
        session.id, tools=[run_tests], max_idle=None
    )
    async with asyncio.TaskGroup() as group:  # Python 3.11+
        running = group.create_task(runner.until_done())
        await follow_session(client)  # your own event loop
        running.cancel()
```

The object returned is the session tool runner, and `runner.until_done()` is the method that sets it working.